More tasks solved for about a third of the price is what a newer model at reduced effort delivered in Anthropic's SWE-bench Pro testing. Over 463 problems of the subset, the cost per solved task fell from $1.17 to $0.39 while the solve rate rose from 92.4% to 94.6%. The baseline was Claude Fable 5.1 at its default effort, and the improved result came from Claude Fable 5.2 set to `low`.